# Choosing a growth skill in the Claude Small Business plugin

Claude's Small Business plugin (Pro, Max, Ultra, Team or Enterprise plan, on the web or in the desktop app) includes skills for growing a business. A skill is a set of instructions for one task. This guide matches common needs to skills.

| If you need to | Use | What you get |
|---|---|---|
| Learn how findable you are | `seo-ai-visibility` | A check of how easily customers find you on search engines and AI assistants, plus the fixes. No connector is required, and Shopify and Wix are optional. |
| See growth at a glance | `growth-pulse` | One page with sales by channel, marketing results, customer reviews and three actions for this week. |
| Decide what to promote | `content-strategy` | A content plan that pushes the winners, based on what your sales data shows is and isn't selling. |
| Produce a campaign | `canva-creator` | A posting calendar, social designs, captions and email copy, built from an approved brief. |
| Post steadily | `social-content-engine` | A full social calendar of on-brand posts in your voice, ready for approval. |
| Understand feedback | `review-reputation` | Reviews and feedback gathered into themes, drafted review replies and customers who have gone quiet. |
| Win outside funding or bids | `grant-rfp-writer` | Grants and bids you qualify for, advice on which are worth pursuing and a drafted application. |

Memorizing these names is optional. You can describe the job in plain words, with no skill name, and Claude selects the skill that fits. Should the result turn out to be a different job from the one you meant, type `/` in the chat bar and choose the skill yourself.